**`params` is where a batch request enables resuming**

The `params` of an individual request in a Claude Message Batch is the place to switch on Resumable Messages (beta, header `resumption-2026-10-08` at batch creation). Each request that might need resuming gets this field:

```json
"resumption": {"type": "enabled"}
```

The setting is made request by request, not once for the batch. It also comes with a caveat: a request that has it can still stop early without a token.